A product designer moved from a team on GitHub to one on GitLab. She used to type a short name like `acme/storefront` in a message and have the repository attached. In her new channel, the same shorthand doesn't bring in the GitLab project.

That shortcut is how Claude Tag references GitHub repositories, where typing `owner/repo` in the message auto-attaches the repository. For GitLab, she gives Claude the full project URL, and Claude reads the project through the GitLab API:

```
@Claude summarize the open issues in https://gitlab.com/acme/storefront
```

The GitLab connector has to be on in the channel. A new thread picks it up automatically, and in a thread that already existed when the connector was added, she asks Claude to use GitLab by name.